**Connector settings in claude.ai: where the tunnel test begins**

A member's connector settings in claude.ai are the starting point for testing a Claude Enterprise MCP tunnel. There, a member of your organization locates the custom connector for the tunneled MCP server and clicks **Connect**, which signs them in. Next comes a request to Claude to use one of the tools that the connector provides. The engineer who deployed the tunnel stack handles the other half, reading the log of `mcp-proxy`, the stack's proxy, no later than 2 minutes after that call.